**Reference: The Nine Tools of Adobe CX Enterprise Coworker**

Adobe CX Enterprise Coworker is a Claude marketplace plugin through which marketers and business practitioners complete marketing tasks, analyze customer experiences and access insights across Adobe CX Enterprise, all by using natural language. Its marketplace listing describes it as built with enterprise governance and context, and says that it delivers trusted assistance at scale.

The plugin provides nine tools. Eight have names that start with `core_`, and one, `ask_aep_agent`, does not. Sorting them by the verb in each name makes the set easier to remember.

| Verb in the name | Count | Tools |
|---|---|---|
| ask | 1 | `ask_aep_agent` |
| set | 3 | `core_set_sandbox`, `core_set_dataview`, `core_set_sub_org` |
| switch | 1 | `core_switch_org` |
| list | 4 | `core_list_sandboxes`, `core_list_dataviews`, `core_list_orgs`, `core_list_sub_orgs` |

The eight `core_` names also pair up by the noun they contain:

- Sandbox: `core_list_sandboxes` and `core_set_sandbox`
- Dataview: `core_list_dataviews` and `core_set_dataview`
- Org: `core_list_orgs` and `core_switch_org`
- Sub-org: `core_list_sub_orgs` and `core_set_sub_org`

In each pair, the "list" tool has a plural noun and its partner has a singular one. The org pair is the only one whose second tool is named with "switch"; the sandbox, dataview and sub-org pairs use "set".